**Q: We onboard lots of people into Zoom Phone for our sub accounts, and I'd like to script adding them and giving them calling plans. Which classic OAuth scope has those APIs?**

Zoom's classic `phone:master` scope, which views and manages all sub accounts' Zoom Phone information, lists them. According to the scope reference in the partner-built Zoom plugin of Anthropic's knowledge-work-plugins repository, its bulk user APIs include Batch add users and Update multiple users' properties in batch. For plans, it has List calling plans, Assign calling plan to a user, Update user's calling plan and Unassign user's calling plan. Plans are not limited to people: the same scope is associated with Assign calling plans to a common area and Assign calling plans to a Zoom Room.